A null `reply_mode` on a Claude Tag Slack channel means the channel has not stored a reply mode yet; `reply_mode` is the setting for how Claude takes part in the channel. In that state Claude follows the reply mode chosen in Slack, if one was chosen, and uses `automatic` otherwise. After a channel stores a reply mode, the value can be changed but can never be cleared. The Anthropic Terraform provider describes this in the schema of `anthropic_beta_claude_tag_slack_workspaces`.